Before moving a Ruby codebase to the Claude API SDK release for API version `2026-10-21`, search it for references to a default version constant on the Vertex and Bedrock platform clients. Every match needs to be rewritten, because the new release removes both constants. The two names to look for are `Anthropic::VertexClient::DEFAULT_VERSION` and `Anthropic::BedrockClient::DEFAULT_VERSION`.